An investor who keeps a portfolio with Public and wants to see it directly in Claude can use a connector made for that purpose. Its tagline names three things that it covers: "View your Public portfolio, market data and preflight trades." The connector is called Public Holdings, and it appears among the plugins in the Claude marketplace.